**When two tenant allowlist headers reach Claude for Government**

A proxy that appends its tenant allowlist without removing a client-supplied one can forward two headers of the same name. Claude for Government refuses such a request instead of choosing between the copies. The appliance should therefore remove any incoming copy and set exactly one. A request arriving with multiple `Anthropic-Allowed-Tenant-Ids` headers receives HTTP 400, and the error code is `tenant_restriction_header_invalid`.